A federation rule's authorization defaults in Workload Identity Federation for the Claude API are a `scope` of `workspace:developer` and a `token_lifetime_seconds` of 3,600. The `workspace:developer` scope gives the minted token the same access as a workspace API key. The lifetime can be set anywhere from 60 to 86,400 seconds. The scope is not always yours to choose, since some products lock it when a rule is created from their flow: the MCP tunnels create-tunnel modal, for example, creates rules scoped to `workspace:manage_tunnels`.